CC0 1.0 Universal is the public-domain dedication that applies to data submitted to the official MCP Registry, which is in preview. Under the License clause of the Registry's Terms of Service, metadata about a submitted Model Context Protocol (MCP) server, such as its schema name and description, URLs and identifiers, is intended to be public and is dedicated to the public domain. Other Registry Data, the terms' name for submitted material about servers and their developers, is treated the same way. The dedication stops there: packages in third-party registries that a listing points to are not covered.